**I'm new to this and have an Anthropic API key. Is there a quick terminal command to see my managed agents?**

Yes. Put your key in the `ANTHROPIC_API_KEY` environment variable and run this curl command against the Claude API:

```bash
curl https://api.anthropic.com/v1/agents \
    -H 'anthropic-version: 2026-10-21' \
    -H 'anthropic-beta: managed-agents-2026-04-01' \
    -H "Authorization: Bearer $ANTHROPIC_API_KEY"
```

The command calls List Agents (`GET /v1/agents`), an endpoint of the Managed Agents beta. The `Authorization` header carries your key as a bearer token, and the `anthropic-beta` header names the beta. With no query parameters, you get a JSON response holding up to 20 agents in its `data` array, with archived agents left out.